# Worked example: building Zoom Contact Center request URLs

A developer needs four Zoom Contact Center API calls and looks them up in `contact-center.md`, the endpoint inventory in the partner-built Zoom plugin for Claude. The inventory gives `https://api.zoom.us/v2` as the base URL. Its methods and paths are generated from the `paths` object of Zoom's official API Hub document, whose OpenAPI JSON is at https://developers.zoom.us/api-hub/contact-center/methods/endpoints.json. Names in braces are placeholders for real IDs.

**Task 1: add a contact to an address book.** `createContact` is a POST, and a GET on the same path (`listContacts`) lists the contacts.

```
POST https://api.zoom.us/v2/contact_center/address_books/{addressBookId}/contacts
```

**Task 2: edit that contact.** Both IDs are needed. PATCH updates the contact, while GET reads it and DELETE removes it.

```
PATCH https://api.zoom.us/v2/contact_center/address_books/{addressBookId}/contacts/{contactId}
```

**Task 3: change a system status.** The Agent Statuses tag has five operations. GET and POST on `/contact_center/system_statuses` list and create statuses, and adding a status ID allows GET, PATCH or DELETE on one of them.

```
PATCH https://api.zoom.us/v2/contact_center/system_statuses/{statusId}
```

**Task 4: copy an asset.** In the Asset Library tag, `duplicateAnAsset` is a POST to a `duplicate` sub-path.

```
POST https://api.zoom.us/v2/contact_center/asset_library/assets/{assetId}/duplicate
```

Had the goal been to remove an asset's items, the call would have been `Deleteassetitems`:

```
DELETE https://api.zoom.us/v2/contact_center/asset_library/assets/{assetId}/items
```